**Two things bug me about an eval I inherited for comparing models on our Claude Platform workload. The system being tested can get at the expected answers, and those answers were generated by one of the models we're comparing. How serious is either?**

Both are high severity. The first is called reachable ground truth: the correct answers are within reach of the system under test. The second is gold derived from a model under comparison, where "gold" means the reference answers that outputs are graded against. Each is likely to make the numbers actively misleading, which is worse than making them noisy.

Report both near the top of your audit, before issues that merely add noise or limit generality. Back each one with evidence such as the file, case ID or transcript line where you saw it.